A developer asks Olu, who administers his company's Claude Code setup, why the deep cloud review can't be run from her session. Olu checks the organization's configuration and sees that Zero Data Retention is enabled.

That setting explains it. Ultrareview, the cloud review started with `/code-review ultra`, can't be run when an organization meets any one of three conditions:

- It has enabled Zero Data Retention.
- It has the HIPAA configuration applied to Claude Code and Cowork.
- It uses customer-managed encryption keys (CMEK).

Olu points her to the local review, which runs in her own Claude Code session:

```text
/code-review
```

This command works on any plan. Claude reviews the changes on her branch, looks for correctness bugs, and reports them in the conversation.